Support tickets at a smart-thermostat maker are piling up because the triage agent was halted automatically. A developer fears that the agent must be rebuilt, and also wonders whether restarting it once will keep it running from now on.

In self-hosted Claude Managed Agents, an agent that risk detection has paused comes back when an administrator opens that agent's page in the console and clicks **Resume**. The button is on the agent's own page, and the action belongs to an administrator.

Resuming is no lasting exemption: the next risk detection check can pause the agent again. It also doesn't restore the sandboxes that the pause ended. For that reason, the developer should open the **Risk detection** page, select the risk and then a session, and read the finding, the evidence, and the recommended fix before asking an administrator to resume the triage agent.